Imagine an invoice extractor built on Claude structured outputs whose schema declares `vendor` and `total`, while the developer also wants a due date. No due date key will be returned until it is declared, either by adding it to the object's `properties` or by adding a field to the class or schema given to the SDK. Every key needs this treatment. The cause is the `additionalProperties` keyword, which structured outputs require to be `false` on objects, so Claude has no way to add a key of its own. JSON outputs and strict tool use both follow this rule.